When several people on a team want to brainstorm with Claude together in a single shared place, the Claude feature built for that purpose is Claude Whiteboards. Everyone works on one board alongside Claude. Readers looking for it in Anthropic's Claude changelog will find its general availability entry labeled with the product Claude and the feature Artifacts.